Players consult a board-game rules assistant throughout game night, and each Claude API request repeats a long rulebook and several lookup functions. The developer turned on prompt caching, yet every request misses. A small router in the app retunes each call according to how hard the question looks.

When every tool-use request is a cache miss, three settings that vary between requests are the likely cause: `tool_choice`, the thinking configuration, and `output_config.effort`. The router should be checked for all three.

The fixes differ. For `tool_choice`, there are two options: keep it stable, or place the `cache_control` breakpoint before the variation point. For the thinking configuration and the effort level, hold both constant for the life of the cached conversation, so the router picks them once when a game session begins and leaves them alone.